**`organization_installation_preference`: the organization-wide setting**

For an organization-owned Plugin, `organization_installation_preference` in the Plugins API is the installation setting that applies across the organization. Every member gets it unless an RBAC Group they belong to holds its own setting. The value comes from one of two places: the Plugin's own setting, or the default of the plugin marketplace the Plugin lives in. This API is for Claude Enterprise organizations only and is not available to Claude Console organizations or organizations with HIPAA readiness enabled.